Ranking suppliers in a script calls for two data structures: a list of catalog rows for the SKU, or product identifier, being ordered, and a lookup of suppliers by `supplier_id`. Python's `csv.DictReader` can build each in a single line:

```python
catalog = [r for r in csv.DictReader(open("/mnt/user/data/supplier_catalog.csv")) if r["sku"] == sku]
suppliers = {r["supplier_id"]: r for r in csv.DictReader(open("/mnt/user/data/suppliers.csv"))}
```

Joining, normalizing, scoring, sorting and printing the winner as JSON remain after that. These lines, preceded by `import csv` and `sku = "SKU-0057"`, come from the example in the `supplier-selection` skill of Anthropic's StockPilot workshop.